# Decision guide: generate fewer tokens, or pay less for each one?

Two families of cost levers on the Claude API answer different questions. Output token management reduces how much Claude writes. The Batch API leaves token counts alone and alters the delivery contract instead.

**Does a rare response run on far too long?** Set `max_tokens`, the hard ceiling on a single response, as a backstop.

**Are ordinary answers wordier than the product needs?** Spell out the exact output shape in the prompt.

**Should the model sometimes quit early?** Register a sentinel string as a stop sequence, a string that ends generation when it shows up in the output. These first three choices are the output levers listed in the Claude Cookbook guide "Cost Optimization on the Claude API" (August 9, 2026).

**Do you know exactly how a valid response ends?** Stop sequences fit here too. A known response tail is one of their two uses, and catching and preventing runaway errors is the other.

**Can the result wait?** Send the work through the Batch API. You submit a set of requests, they are processed asynchronously within 24 hours, and all of their tokens bill at 50% off.

**Do the deferred requests already use prompt caching?** Keep it. Prompt caching, which reuses tokens instead of reprocessing them, continues to apply inside a batch, so its discount and the batch discount stack.

**Does the step need a tool loop?** Then it doesn't belong in a batch. Batch requests are single-shot, with no tool loop in the middle of the batch. In an agent system, batch a step such as the first classification pass, which reads every item quickly and picks the ones that need the full agent.